**Porting budget-removal code between languages**

Code that lifts the spending limit from a Claude Managed Agents (beta) session looks different in each SDK, so a direct copy rarely works. Before porting it, remember that a removed session budget can't be replaced afterward. A plain null value does the job in TypeScript (`budget: null`), Ruby (`budget: nil`), C# (`Budget = null`) and the CLI (`--budget null`). Java writes `.budget(Optional.empty())`, and Rust writes `.budget(Nullable::Null)`. PHP passes the null through `requestOptions: ['extraBodyParams' => ['budget' => null]]`. In Go, the session update sets `Budget: param.NullStruct[anthropic.BetaManagedAgentsBudgetLimitParam]()`.